Binder Gauntlet's back-tests page, in Anthropic's life-sciences repository, recommends treating its interface-confidence screen (ipSAE from ESMFold2 and Protenix) as a floor-and-ceiling check. A design that scores with the negatives has failed. A design that scores with the binder anchors, natural and engineered PD-1, "has earned a look by a protein scientist, nothing more." The page says not to rank designs against one another by "strength" on the screen, and never against antibodies, because in the PD-L1 test it missed three of the five antibody-derived binders and three of the four marketed ones.